**Can I extrapolate linearly? If one effort step down on Claude saved X, two steps should save 2X.**

That projection will overshoot. When you lower Claude's effort setting in an eval-driven cost search, savings saturate stepwise: each step down saves less than the one before, while variance in the results grows. The second step buys a smaller discount and noisier eval scores.

Measure every step instead, and stop inside the noise band, meaning the range your eval results move between repeat runs of the same configuration. Also re-check prompt cache health after each effort decision (for instance, that `cache_read_input_tokens` is nonzero), because a lever change can silently invalidate the cache and distort the cost you measure.